With the Claude Console's workspace picker, available on pages such as Files (`platform.claude.com/files`), you can reach the resources of a particular Claude API request: sessions, files, message batches and skills, for example. Start from the ID in the response's `anthropic-workspace-id` header. Look up the name that goes with that ID on the Workspaces page at `platform.claude.com/settings/workspaces`, then choose that workspace in the picker.